Knowing who has confirmed an upcoming GoHighLevel visit means looking at the status of coming appointments and at customers' replies. The remaining customers can then receive a brief text about confirmation, sent once approval has been given. The Appointment Booking for GoHighLevel plugin, found in the Claude marketplace, puts these steps together in a skill named `confirm-visits`.